**Questions and answers on the Fitch Solutions plugin and its "rdr-" tools**

*Whose content does the plugin reach?*
According to its page in the Claude marketplace, the Fitch Solutions plugin gives access to BMI country and sector risk analysis, CreditSights intelligence, and Fitch Ratings credit research and data. The page says that one governed MCP (Model Context Protocol) connection serves all of them, and it sums the product up with the tagline "Fitch credit intelligence, inside your AI workflow."

*What can be queried with it?*
The marketplace page says that ratings, financials, key rating drivers, research and deal insights can be queried without leaving the user's AI workflows.

*Which tools begin with "rdr-"?*
There are eight of them: rdr-get-entities, rdr-get-issues, rdr-get-ratings, rdr-get-financial, rdr-get-krd, rdr-get-peers, rdr-get-research-list and rdr-ask-research.

*Do those names echo the material that can be queried?*
Several do. The word "ratings" appears in rdr-get-ratings, "financial" appears in the singular in rdr-get-financial, and "research" appears in both rdr-ask-research and rdr-get-research-list. The letters in rdr-get-krd match the initials of "key rating drivers".

*Is there an "rdr-" tool with "deals" in its name?*
None of the eight has it. The plugin's one tool name containing that word is cs-get-deals-and-tranches, which belongs to its other prefix, "cs-".